A commercial lawyer heading into a negotiation already finds documents quickly enough. What she lacks is a view of how the other side might read the same issue, and she asks whether AI tools offer anything beyond speed. Thomson Reuters CTO Joel Hron said they do, speaking of his company's tools built on Claude in Amazon Bedrock: "We're not just providing faster information access—we're delivering a more complete and comprehensive view of all sides of an issue." He sees tremendous value in giving professionals multiple sides and perspectives of complex problems.

Anthropic's case study on Thomson Reuters spells out what this means by profession. Lawyers get deeper insights for contract negotiations and legal strategy. Tax professionals get an understanding of multiple perspectives on complex issues. The case study says this analysis helps professionals make better decisions for their clients.